**Standing permission such as "always push after you commit"**

Telling Claude to remember something like "always push after you commit" is meant to save repeated confirmations. On December 10, 2026, Claude Code 2.1.345 restored that behavior: Claude could once more carry out a remembered go-ahead without asking on every occasion. The condition was that the user had asked Claude to remember it. The Claude Code feature that this change applied to is auto memory.